**Why Auto mode can be off in Code sessions despite `autoModeEnabled`**

An administrator of Claude Desktop on 3P may set `autoModeEnabled` to `true` and still find that Code sessions have no Auto mode, the classifier-reviewed mode for Claude's actions. One cause to check is a separately deployed Claude Code managed-settings file, which can switch the mode off for Code sessions regardless of `autoModeEnabled`. The entry responsible is `disableAutoMode` with the value `"disable"`.